**`claude`, `text` and `inverseText` theme tokens in Claude Code**

The `claude` token in a Claude Code custom theme sets the primary brand accent, which colors the spinner and the assistant label. `text` sets the default foreground text. `inverseText` applies to text drawn on top of a colored background, with status badges as one example. All three go in the `overrides` object of a theme file in `~/.claude/themes/`:

```json
{
  "base": "dark",
  "overrides": {
    "claude": "#bd93f9",
    "text": "#eeeeee",
    "inverseText": "#111111"
  }
}
```